**Five seconds to undo in Canopy**

Five seconds is the window offered by an undo toast, a brief on-screen message for reversing an action. Other toasts report failures or confirm actions like creating or saving an issue. All of them are local, and external push notifications are excluded. This is the notification design for Canopy, a JIRA-like project management app, as written in its build plan at `prompts/canopy/BUILD_PLAN.md` in the archived Anthropic repository `riv2025-long-horizon-coding-agent-demo`.